**`"max_jwt_lifetime_seconds": 7500`**

`"max_jwt_lifetime_seconds": 7500` is what an Anthropic federation issuer receives when it is created through the **Microsoft Entra** tile of the Claude Console's **Connect workload** wizard. The field caps the accepted span between a token's `iat` and `exp`, and 7,500 seconds is a little over 2 hours. Entra `client_credentials` tokens, the kind that Azure Kubernetes Service (AKS) pods obtain with Entra Workload Identity, last 60 to 90 minutes by default and fit inside it. A tenant token-lifetime policy or Continuous Access Evaluation (CAE) can make them last longer than the cap.